**Q: I've got generated values for my variables. How do I see what Claude actually answers with them plugged in? And what's with the five braces in that f-string?**

Use `call_claude_with_template(prompt_template, variables)` from the Claude Cookbook's synthetic test data notebook (Python). It substitutes each value into its `{{var}}` placeholder and sends the filled template as a user message with `max_tokens=8000`:

```python
filled_template = prompt_template
for var, value in variables.items():
    filled_template = filled_template.replace(f"{{{{{var}}}}}", value)
response = CLIENT.messages.create(
    max_tokens=8000,
    messages=[{"role": "user", "content": filled_template}],
    model=MODEL_NAME,
)
```

Here `CLIENT` is `anthropic.Anthropic()` and `MODEL_NAME` is `"claude-sonnet-5-5"`. The five-brace f-string produces the variable name wrapped in double braces, so `QUESTION` becomes `{{QUESTION}}`, the placeholder to replace. The `variables` argument is a dictionary mapping names to values.